**MCP server works in Claude Code. How do I get it into claude.ai and Cowork?**

Host it at a public HTTPS URL, then have people add that URL as a connector, which is the name Claude users see for an MCP server. That route covers claude.ai, the Claude desktop and mobile apps, and Cowork. Hosting is needed because on those surfaces Claude connects to a URL-added connector from Anthropic's infrastructure over the internet, so the `localhost` address that worked in Claude Code can't be reached. Check your authentication before sharing the URL. A server with no sign-in, such as the `roll_dice` example from Anthropic's MCP server quickstart, lets anyone who can reach it call its tools.